**`$.prompt.suggest` shows nothing in VS Code. Is my Claude Code mod broken?**

*No error, no suggestion. The call just resolves with `isShown: false`.*

Your mod is fine; this is how the Claude Code VS Code extension handles the call. The prompt box in the chat panel has dim suggestion text, and the panel reserves it for Claude's own suggestions. A mod's `$.prompt.suggest` call therefore displays nothing there and resolves with `isShown: false`.

If your mod should work in the panel as well as the terminal, check `isShown` on the result instead of assuming the user saw the suggestion. One alternative is `$.ui.toast('Your message')`, since the panel shows toasts in a stack directly above the prompt box and cuts them at 500 characters.